An analysis job that gives Claude Opus 4.5 a 50,000-token thinking budget is exposed to timeouts, as is any request whose budget goes beyond 32,000 tokens. The budget here is `budget_tokens`, the setting of extended thinking, a deprecated mode for earlier Claude models. To avoid timing out on requests of that size, Claude Platform directs developers to submit them with batch processing.